**How Claude Code uses the contents of CLAUDE.md**

CLAUDE.md, the Markdown memory file for a Claude Code project, reaches Claude by being appended to your prompt. Claude Code adds the file's contents to what you type. If the file says "Prefer named exports" and you ask for a new React component, Claude receives your request together with that rule, even though you never typed it yourself.